A support operations lead at a small software company wants her team to practice building an AI agent for front-line tickets. What she cares about most is whether the agent can tell a problem it should fix from a problem it should hand off.

The customer-support breakout in Anthropic's agent-sdk-workshop repository fits that goal. A breakout is one of the workshop's exercises, and this one has participants build a tier-1 (first-line) support agent. The agent triages tickets, searches a knowledge base, and then either resolves each ticket or escalates it. The aim of the exercise is good judgment about which of those two actions to take. Her team would work on a queue of four open tickets, T-1047 through T-1050, and tune the agent's system prompt and sub-agents to see how its decisions change.